**Q: Our legal team wants to know what entity the Model Context Protocol belongs to and where the trademark rules are. Can the maintainers just rewrite the governance on their own?**

The Model Context Protocol project has been established as "Model Context Protocol a Series of LF Projects, LLC". The policies that apply to the project and to everyone participating in it, including the guidelines on using trademarks, are published at https://www.lfprojects.org/policies/, so that is the address to send your legal team.

On your second question, no: approval inside the project is not enough. A governance change that has been approved under the provisions of MCP's governance document must also be approved by LF Projects, LLC.